**SessionStart with the `compact` matcher in Claude Code**

A SessionStart hook whose matcher is `compact` runs right after Claude Code compacts a long conversation, a step that drops a lot of detail. Whatever plain text the hook prints to standard output while exiting 0 is added back into context. This is the hook to use for re-injecting information after compaction. PostCompact also fires afterward, but it is not the one that gets its output back into the conversation.